Nobody on the film festival's small tech team ever touched how replies are delivered, yet their program-guide agent drops its longest write-ups. A volunteer suggests looking for something that holds back partial output. The server's configuration shows the `gateway` provider with the `vertex-raw-predict` format.

That format changes the diagnosis. In self-hosted Claude Managed Agents, the `gateway` provider's `streaming` setting is off by default for two formats: `vertex-raw-predict` and `bedrock-invoke`. Since the team never enabled it, their replies aren't streamed, and the no-streaming fix applies.

They should raise the read timeouts on the model gateway, the service that relays model calls, and on its proxies to match `limits.model_call_timeout`, which defaults to 20 minutes. Had someone turned streaming on for either format, the first step would instead be to disable buffering in the gateway.